Did a Claude API request using the tools released on February 24, 2025 have to send a beta header? That depended on which tool it used. A request limited to the bash tool `bash_20250124`, the text editor tool `text_editor_20250124`, or both needed none. Once the computer use tool was involved, the header `computer-use-2025-01-24` became mandatory. The version carrying that requirement, alone among the three that Anthropic updated that day, was `computer_20250124`.